**Our pipeline substituted its own values into the EFS deploy command. How do we recover?**

The external ID and role names for Enterprise Frontier Safeguards (EFS, beta) storage on Amazon S3 come out right when the **Connect storage** command runs exactly as shown, so find out which value changed.

For a changed organization ID, run the dialog's command again. Terraform may stop because the ID changed, and its message says what to add to the command.

CloudFormation has two cases where you inspect first: `RoleDigest` changed, or the organization ID changed and your stack's name differs from the dialog's. Open the stack whose deploy succeeded in the AWS CloudFormation console. Read **Created time** on **Stack info** and `BucketName` on **Outputs**, because the next step depends on what they show.